Before a new matter is created in the regulatory-legal plugin of Anthropic's claude-for-legal repository, its name is checked for reuse in two places: among the open matters in `matters/` and among the closed ones in `matters/_archived/`. A match in either means Claude is instructed to ask the user for another name. The name is written in lowercase with hyphens, for example `zenith-renewal`, and is called a slug. The check is the first step of `/regulatory-legal:matter-workspace new <slug>` in the `matter-workspace` skill.